**Triage table: four legacy thinking configs bound for Claude Sonnet 5.6**

A repository holds four stored `thinking` settings for Claude API requests, written for earlier models. All four jobs are moving to Claude Sonnet 5.6, where thinking is always on. The same verdicts apply to Claude Opus 5.6 and Claude Opus 5.5.

| Stored setting | Result on Claude Sonnet 5.6 | Action |
|---|---|---|
| `{type: "enabled", budget_tokens: 2048}` | 400 | drop the budget, set effort |
| `{ type: "disabled" }` with effort `low` | 400 | remove `thinking`, keep effort |
| `{ type: "disabled" }` with effort `high` | 400 | remove `thinking`, choose effort |
| `{ type: "adaptive" }` | accepted | keep |

*The budget row.* `budget_tokens` is how older models enable thinking, and they require a value of at least 1024 that is below `max_tokens`. It is deprecated on Opus 4.6 and Sonnet 4.6. Sonnet 5+, Opus 4.7+ and Fable / Mythos 5/5.1/5.2 no longer have it and return a 400, as does Claude Haiku 5.5, which supports only adaptive thinking.

*The two disabled rows.* Both are valid on Claude Opus 5, which lets thinking be switched off up to effort `high` and returns a 400 only when `disabled` meets `xhigh` or `max`. No effort level makes `disabled` valid on Claude Sonnet 5.6, Claude Opus 5.6 or Claude Opus 5.5.

*The adaptive row.* Adaptive thinking is the mode for Fable / Mythos 5/5.1/5.2, Opus 4.6+ and Sonnet 4.6+.

With budgets and disabling both unavailable, each job states how much thinking it wants through `output_config.effort`, for example `output_config: { effort: "low" }` for the job that used to run with thinking off at that level.